A paralegal who writes code on weekends has a small fix she would like to give to Anthropic's Claude for Legal project. She worries that strangers will then expect her to answer their questions for years.

Section 6 (Support and Warranties) of the project's Individual Contributor License Agreement v2.2 settles this. The agreement is the file CLA.md in the anthropics/claude-for-legal GitHub repository. It calls original work that a person intentionally submits to Anthropic, PBC for inclusion in, or documentation of, its products a "Contribution".

Under section 6, contributors are not expected to provide support for their Contributions, except to the extent they want to. The wording gives three choices: "You may provide support for free, for a fee, or not at all." The paralegal can therefore answer questions without charge, charge for her help, or give no support.